Rosa runs a two-van landscaping company and has noticed that her business status report colors things green, yellow or red. She wants to know where those lines come from and whether she is stuck with them.

They come from a reference file. The business-pulse skill in Anthropic's Small Business plugin, published in the GitHub repository anthropics/knowledge-work-plugins, keeps its cutoffs in `small-business/skills/business-pulse/reference/thresholds.md`. That file sets red, yellow and green boundaries for each section of the pulse, covering cash and finance, revenue and sales, and the sales pipeline.

Rosa is not stuck with them. The file calls the numbers "SMB defaults" and says to "edit them to match the owner's actual targets and plan." If her plan calls for different revenue or cash targets, she changes the values in thresholds.md to fit it.